**The Auto mode tab in `/permissions`**

The `/permissions` command in Claude Code gained an Auto mode tab in version 2.1.246, dated August 25, 2026. That tab showed the classifier rules used by auto mode and let the user change them there. Viewing and editing were both supported from the same tab, which sits inside the `/permissions` interface:

```
/permissions
```